The cost-reduction walk is an eval-driven procedure over a grid of Claude model tiers (rows) and effort levels (columns), typically used when migrating from an older model to a current one. It enters at the highest cost-plausible new-generation tier at low effort. A pass on the quality floor steps down a tier, a fail steps right to higher effort, and the cost of the incumbent (the best passing cell so far) prunes the rest. Above the grid, the frontier tier's low-effort cell is the on-fail extension; below it, the old model at low effort is the round-0 diagnostic.